**The Owner condition and related checks for Claude Tag plugins**

The Owner condition lets the Claude Tag API (beta, Claude Enterprise organizations only) add a plugin to a Bundle only if your organization owns it or Anthropic publishes it. A member's own plugin never qualifies. Content scanning must not be withholding the plugin either. For one from a marketplace that Anthropic publishes, your organization must not have hidden that marketplace, and some such plugins first need the marketplace added or the plugin approved in claude.ai. A failure returns `400` with `plugin_not_available`.